For `AGENTS.md` to be in Claude Code's context without depending on Claude's choice to open it, the file has to be loaded, not merely mentioned. A prose request inside `CLAUDE.md` to go and read it leaves the decision to Claude, and by default that `CLAUDE.md` also prevents direct reading. Removing the `CLAUDE.md` lets v2.1.277 and later pick up `AGENTS.md` themselves. If the `CLAUDE.md` must remain, swap the written request for the import line `@AGENTS.md`.